Which models let a developer on Amazon Bedrock (bedrock-runtime) add a system instruction after a conversation has begun? Claude Haiku 5.5, Claude Sonnet 5.5, Claude Sonnet 5.6, Claude Opus 4.8, Claude Opus 5, Claude Opus 5.5, Claude Opus 5.6, Claude Fable 5, Claude Fable 5.1, Claude Fable 5.2, Claude Mythos 5.1 and Claude Mythos 5.2 are the listed ones. Claude Mythos 5 is not among them. The request uses the Messages API through InvokeModel, since Converse is excluded, and the capability is named mid-conversation system messages, after the `role: "system"` entry added to `messages`.